**Questions and answers: Claude Code beyond the terminal, release 2.1.273**

The Claude Code 2.1.273 release (September 15, 2026) included changes for the Claude app, artifacts, Claude Code on the web and Claude Tag.

*Could a Remote Control session be forked from the Claude app?*
Yes, this release added that. It applied to sessions started with `claude --remote-control` or with the `/remote-control` command.

*Where did the forked session run?*
It ran on the user's own computer, as a background session. The Claude app was the place where the fork was started.

*What happened if the connection dropped while an artifact was being published?*
If the publish had already reached claude.ai, it was re-sent safely. Before the improvement, that situation could end in a failure or in a duplicate version of the artifact.

*Did deleting one field from an artifact's database require rewriting the document?*
Not after 2.1.273. Artifact database writes were improved so that an update could remove a single field and skip the full rewrite.

*An admin can't find "Share cloud sessions" on the Claude Code page. Where did it go?*
That Claude Code on the web setting was relocated to Data and privacy. Data and privacy admins could also manage it there.

*Why did Claude Tag start watching a channel that nobody asked it to watch?*
The release changed Claude Tag so that Claude began watching related public channels by itself. An incident channel that a conversation depends on was the example given. Until then, Claude had done this only on request.